**How to read an empty `text` block in a Compliance API remote session transcript**

A transcript fetched from the Claude Compliance API can contain a `text` block with nothing in it. These steps show how to get the transcript and how to interpret such a block.

1. Request the transcript. Send a GET request to the remote session messages endpoint, replacing `{claude_remote_session_id}` with the identifier of the remote session that you want:

```
GET /v1/compliance/apps/sessions/remote/{claude_remote_session_id}/messages
```

2. Work through the entries. Each `MessageListResponse` object is a single entry in the remote session transcript.

3. Sort the blocks by kind. An entry's `content` is a discriminated union, a value that takes one of several distinguishable forms. Here the forms are `text`, `tool_use`, `tool_result` and `control` blocks.

4. Check any empty `text` block for `added_as_context: true`. Claude's apps add some notes for the assistant to a user's message without showing those notes to the user. Some notes of this kind are withheld from the transcript. The block itself still appears, but it is returned empty and carries `added_as_context: true`.

5. Do not assume that all added text is missing. The withholding applies only to some of these notes. Other added text is returned in full, so its wording can be read in the transcript.